**A chat missing from the list versus a chat marked deleted**

When a user deletes a chat in claude.ai, the Claude Compliance API keeps listing it, with `deleted_at` populated and an empty `name`. A removal made through the API looks different: the chat drops out of list responses altogether, it can't be restored, and its messages and the files attached to them go with it. That second outcome is the work of Delete chat, an endpoint available to Claude Enterprise organizations whose Compliance Access Key has `delete:compliance_user_data`.